**Q: To see what compaction threw away, I planned to check whether my agent still has certain details in context when the run ends. Good approach?**

That test can mislead you. By the end of the run, the agent's context may include reads that happened after compaction fired, so a detail could be present even though the summary never kept it.

Inspect the compaction summary itself. With the Claude API's `compact_20260112` context edit (beta `compact-2026-01-12`), which swaps older turns for a model-written summary, that text arrives in a typed compaction content block. Save `block.content` when it fires, then search that saved text for the details you care about. This measures what the summary preserved, separately from anything the agent picked up afterward.